# Design note: one Managed Agents stream client, three addresses

**Goal.** Our tool follows Claude Managed Agents sessions on the Claude API, Claude Platform on AWS and Google Cloud (Anthropic managed). It uses the beta Stream Events endpoint, a GET request that returns a session's events as server-sent events. This note covers how the tool builds the URL and names the workspace; credentials also differ by platform and are outside its scope.

**Shared part.** Every address ends in `/v1/sessions/$SESSION_ID/events/stream`, with the session's id in the path. Only the prefix varies.

**Claude API.** The host alone is the prefix:

```text
https://api.anthropic.com/v1/sessions/$SESSION_ID/events/stream
```

**Claude Platform on AWS.** The hostname contains the AWS region, so the configuration needs a region value:

```text
https://aws-external-anthropic.$AWS_REGION.api.aws/v1/sessions/$SESSION_ID/events/stream
```

**Google Cloud (Anthropic managed).** The prefix lists the project, the `global` location and the workspace id, then ends in `/invoke`:

```text
https://claude.googleapis.com/v1/projects/$ANTHROPIC_GOOGLE_CLOUD_PROJECT/locations/global/workspaces/$ANTHROPIC_GOOGLE_CLOUD_WORKSPACE_ID/invoke/v1/sessions/$SESSION_ID/events/stream
```

**Workspace placement.** The two cloud examples put the workspace id in different places. On AWS it travels in a header, `anthropic-workspace-id: $ANTHROPIC_AWS_WORKSPACE_ID`, and the URL doesn't mention it. On Google Cloud it is a path segment after `/workspaces/`, and the example sends no workspace header.

**Decision.** Each platform profile in the tool stores a URL prefix and a list of extra headers. The AWS profile adds the workspace header to its list, the Google Cloud profile builds the workspace id into its prefix, and the code that appends the session path is written once for all three.